**Setup for the Claude Cookbook guide "Classifier fallback and billing for Claude Fable 5"**

The Claude Cookbook guide "Classifier fallback and billing for Claude Fable 5", published June 9, 2026, uses the Anthropic Python SDK at version 0.108.0 or later:

```bash
pip install -U "anthropic>=0.108.0"
```

In its examples, the client created by `Anthropic()` reads `ANTHROPIC_API_KEY` from the environment. The key goes in a `.env` file or is exported in the shell before the live examples are run.